Developers who hit common problems with the Zoom Video SDK, on any platform, can find issues matched to possible causes and fixes in a single troubleshooting guide. The guide belongs to the video-sdk skill of the Zoom plugin, a Claude plugin whose purpose is to help plan, build and debug Zoom integrations. It is a partner-built plugin, published in the GitHub repository anthropics/knowledge-work-plugins.